The `admin` block shown here is the organization-level half of an Anthropic Terraform provider configuration that manages both organization resources and Managed Agents resources on the Claude API. Its `profile` argument names the organization-level profile, the one produced by `ant auth login --profile admin --scope org:admin`. Setting `workspace_id` in this block isn't allowed.

```hcl
provider "anthropic" {
  alias           = "admin"
  organization_id = var.organization_id
  profile         = "admin"
}
```